Every rate-limit entry of an Anthropic workspace is fetched unless the Terraform configuration sets a cap. Writing 0 as the cap has the same effect as leaving it out: the full list is retrieved. A ceiling on the number of fetched items is set through `max_items`, an optional Number on the `anthropic_workspace_rate_limits` data source of the Anthropic provider.

```hcl
data "anthropic_workspace_rate_limits" "capped" {
  workspace_id = "<workspace ID>"
  max_items    = 5
}
```